**Q: Claude Code prints a warning at startup that my `Read(*)` rule "adds nothing to Read's default". Is my config broken? What should I do?**

The fix is a simple cleanup. When the startup warning says your `Read(*)` rule `adds nothing to Read's default`, you can delete that rule from your settings file. File reads within the working directory and additional directories already need no approval, even in Manual mode.

If you're unsure where the rule lives, run `/permissions`. That dialog lists every permission rule along with the `settings.json` file it comes from. Should your aim have been to pre-approve reads outside the working directories, the allow rule for that is the bare name `Read`, though some calls, such as reads from network paths, still aren't pre-approved.